Claude Design is a design tool that takes its instructions in plain language. A user describes what they want in ordinary words, and the tool produces the design. Anthropic's description of the Code with Claude session "Designing with Claude: from prompt to production" says that these outputs are production-quality and that the tool ships them in the user's own brand.